**Q: Hi! I'm new to Zoom's web SDK. I want people to be able to use a background image instead of their room, and to share the sound from a browser tab. Where do those work?**

Both features are limited to a few browsers. In the Zoom Meeting SDK for Web, virtual background works on Chrome, Firefox and Edge. Safari, iOS/iPadOS and Android do not support it.

Sharing tab audio is narrower still: only Chrome and Edge support it, and on both it requires SharedArrayBuffer, which you get by enabling COOP/COEP headers. Firefox, Safari, iOS/iPadOS and Android cannot share tab audio. These limits come from the browser support reference in the Zoom plugin, a partner-built Claude plugin in the anthropics/knowledge-work-plugins repository.